**Email invitations to Claude artifacts: what works for outside invitees**

An email invitation (beta on Pro, Max, Ultra, Team, and Enterprise plans) gives a person outside your organization access to a Claude artifact, but not to everything in it. Parts of the artifact that use Claude may not work for them, and parts that use your connectors don't work. Docs and sheets follow a different rule. A person invited to a doc or sheet can ask their own Claude to work on it, staying within the access level you gave them.